# Exercises: coordinates in the browser use tool

These problems assume Claude's browser use tool (`browser_toolset_20260801`) with `claude-sonnet-5-5`. The executor is the application code that runs member calls in a browser.

**1.** A click arrives with `{"type": "coordinate", "x": 0, "y": 0}`. Does it hit the browser's title bar?

*Solution.* No. Coordinates use the pixel space of a full-viewport `screenshot`, which starts at the rendered page's top-left corner. The desktop and window frame are outside it.

**2.** The model calls `zoom` on a small toolbar, views the enlarged image, then clicks at (910, 64). A colleague wants to convert that point from zoomed-image space. Should they?

*Solution.* They should not. Zooming keeps the frame as it was, so the `region` given to `zoom` and the click that follows are both in full-viewport pixels.

**3.** Where in the request do you state the viewport's width and height?

*Solution.* Nowhere, because the toolset declares no display dimensions. `claude-sonnet-5-5` infers the size from the screenshots it receives, which is why an executor should return all of them at one size.

**4.** Sort these by accepted target: `scroll`, `scroll_to`, `hover`, `form_input`, `left_click_drag`, `double_click`.

*Solution.* `scroll` takes only a coordinate, and so does `left_click_drag` in both `from` and `target`. `scroll_to` and `form_input` take only an element reference such as `ref_2`. `hover` and `double_click` take either.

**5.** Complete the three groups from problem 4.

*Solution.* The remaining coordinate-only members are `mouse_move`, `left_mouse_down` and `left_mouse_up`. The remaining reference-only member is `file_upload`. The remaining members that accept both are `left_click`, `right_click`, `middle_click` and `triple_click`.